**What did Augment Code say about Google Cloud's reliability?**

Igor Ostrovsky, CTO and co-founder at Augment Code, gave this assessment in Anthropic's case study on the company: “Google’s core cloud services are stable—no networking or DNS issues. With Google Cloud, we can adapt quickly to changes.” The statement is Ostrovsky's own account. Infrastructure reliability was one of three main factors in Augment's choice of Claude on Google Cloud, alongside code understanding and security. The case study also notes that Augment's implementation uses several Google Cloud services for model experimentation.